An engineer building a remote job-interview tool needed to sketch what happens between a candidate opening the link and the call starting. He knew he wanted tests, but not their sequence.

The Zoom plugin for Claude sets out a five-step flow in its "Probe SDK Preflight Readiness Gate" use case, which runs Zoom's Probe SDK ahead of joining to find device, browser, and network issues early:

1. Ask for media permissions and enumerate the devices.
2. Run targeted diagnostics on the selected microphone, camera and speaker.
3. Run a comprehensive network probe and collect the final report.
4. Apply a readiness policy (`allow`, `warn`, `block`) and present next steps.
5. Launch the meeting or session only when the policy permits.

In his design, a candidate goes through the device tests and the network probe before any decision is made, and the interview opens last.